LZ Virtual Mail, the Claude Marketplace listing for managing digitized postal mail in Claude, requires a LegalZoom Virtual Mail account. The listing adds that having an account does not settle every feature. Some features depend on four things: the user's account, the plan, the verification status, and the actions available for each mail item.